The README of Anthropic's Claude for Financial Advisors plugin lists 23 third-party connectors: 55ip, Addepar, BlackRock, Black Diamond, CAIS, Capital Group, Conquest Planning, Envestnet Tamarac, FINNY, Flourish Financial, Franklin Templeton, iCapital, Invesco, Jump, MoneyGuide, MSCI, Nevis, Orion Advisor Solutions, Schwab, Vanguard, Wealthbox, Wealth.com and Zocks. They join other connectors already available in Claude, which include Microsoft 365, Salesforce, Box, FactSet, S&P Global and Morningstar.